**I was going to write a plain synchronous `fn main()` for my Claude experiment in Rust and unwrap everything. Is that how the quickstart does it?**

It isn't. The Anthropic Rust SDK quickstart uses an async entry point marked with `#[tokio::main]` that returns `anthropic::Result<()>`, which lets you propagate errors with `?`. The client comes from `Client::from_env()?`, and the Messages API types `MessageCreateParams`, `MessageParam` and `Model` are imported from `anthropic::types::messages`.

```rust
use anthropic::{
    Client,
    types::messages::{MessageCreateParams, MessageParam, Model},
};

#[tokio::main]
async fn main() -> anthropic::Result<()> {
    let client = Client::from_env()?;
    Ok(())
}
```

Your request code goes between the client line and `Ok(())`. Add Tokio beforehand with `cargo add tokio --features macros,rt-multi-thread`.